**Missing `pattern`: not a harness bug**

`pattern` is the word that the Claude API's preserved thinking diagnosis uses to name a history edit. A dropped `thinking` block or a 400 can arrive without one. If the diff between the two requests also shows no change and the digests match, nothing that the app sent differs, so its harness is not at fault. Report the request id to Anthropic.